**Computer-level profile for Claude Desktop on macOS**

The computer-level profile is where a Mac should carry `bootstrapUrl`, the key that points Claude Desktop at Claude for Government. When `bootstrapUrl` is not in that profile, the app can show only the claude.ai sign-in screen, with no organization option. A Mac can have two profiles at once, one user-level and one computer-level. In that case, copy all of your keys into the computer-level profile, then fully quit Claude Desktop and reopen it.